# Decision guide: where to handle pointer input in a Claude Code shader backdrop

A Claude Code mod that animates the Desktop app's Code tab backdrop with a `Shader` element (Claude Code v2.1.326 or later) has two places to react to input: the shader file, which runs on the GPU for each pixel, and the mod's `ui.pointer` hook. The effect you want decides which one to use.

**Something follows the pointer.** Use the shader. Pointer movement never fires `ui.pointer`, so loop over `pointers` from `claude-code/shader`. That loop includes the mouse, every finger, and each lifted pointer for one second afterwards. A mouse that rests for half a second is treated as lifted. Each entry has `at` (position), `age`, `down`, and `gone`, which counts from 0 to 1 after the lift.

**Something moves on its own.** Import `time`, the number of seconds since the shader started.

**A press gets visual feedback only.** Stay in the shader and use `pointer.down * (1 - pointer.gone)`. It equals `1` during a press and then fades, and your mod's state doesn't change.

**An effect is timed from the press.** Look at every pointer for `down` at `1` and read its `age`, the seconds since the press. Don't assume the first entry: a press arrives as a new pointer and can sit anywhere in `pointers`.

**A click changes the mod's state.** Use `ui.pointer`. It reaches the mod when the mod has set the theme and the click lands on uncovered backdrop, limited to two clicks a second with the rest dropped.

```javascript
on('ui.pointer', async ($, e, next) => {
  warm = 1 - warm
  $.ui.invalidate('ui.render')
  return next(e)
})
```

The shader declares such numbers, eight at most, as in `values({ warm: [0, 1] })`. The `invalidate` call sends the new number through the `Shader` element's `values` prop.